Tomasz, an operations lead at a design agency, keeps a catalog of the software his researchers use. One of them has asked to connect the team's customer research to Claude, and Tomasz needs to record exactly which tools the add-on brings with it.

The add-on is the Dovetail plugin on the Claude marketplace, which connects a user's customer intelligence to Claude. Its listing names nine tools, so his catalog entry can reproduce them in full:

- `get_project_highlights`
- `get_project_insight`
- `get_insight_content`
- `list_project_insights`
- `get_data_content`
- `get_project_data`
- `list_project_data`
- `get_dovetail_projects`
- `search_workspace`

Six of the names begin with `get_`, two begin with `list_`, and one, `search_workspace`, begins with `search_`. Tomasz copies all nine identifiers into the catalog and notes the listing's address, https://claude.com/marketplace/plugins/dovetail, beside them.